**Q: Writing a validator for our Claude Managed Agents configs. Which keys are legal inside a `configs` entry of an `mcp_toolset`? I was going to require `type`.**

Drop that requirement, because an MCP `configs` entry has no `type` field. It takes only three keys:

- `name`, the bare tool name as the MCP (Model Context Protocol) server reports it
- `enabled`
- `permission_policy`

Your validator should also flag the web settings that `web_search` and `web_fetch` accept in the agent toolset (`agent_toolset_20260401`), such as `allowed_domains` and `blocked_domains`. None of them belong in an MCP entry. An entry using all three legal keys looks like this, with a placeholder for the tool name:

```json
{ "name": "<tool name>", "enabled": true, "permission_policy": { "type": "auto" } }
```